GitLab can be connected with Claude-powered agents, according to its listing on the Claude Marketplace. The listing says this connection lets developers stay productive without leaving their existing workflow. It presents the capability under the line "Work in the tools your teams already use," one of the items in its "What you can do" list.